A spreadsheet-modeling product uses one agent to build financial forecasts. The developer wants another model's opinion on the plan before the agent proceeds, and she was about to add that model's name to the list of helper agents.

Claude Managed Agents (beta) calls this an advisor: a model that the session's primary thread, where the session's own agent works, can consult mid-turn while still doing the work itself. It is a setting of its own in the `multiagent` block and does not go in `predefined_agents`, the list of previously created agents.

```json
{
  "multiagent": {
    "type": "multiagent_20261001",
    "advisor": { "type": "enabled", "model": "<model id>" }
  }
}
```

She replaces `<model id>` with the advisor model's ID. Only the primary thread can consult it, and consultations are billed at the advisor model's rates. Advisor models are unavailable on Amazon Bedrock.